`outbound_campaign` is the resource in the OAuth scopes for Zoom Contact Center outbound campaigns. The Zoom plugin's granular scopes reference, in Anthropic's knowledge-work-plugins repository, gives it four scopes:

```
contact_center:write:outbound_campaign:admin
contact_center:read:outbound_campaign:admin
contact_center:update:outbound_campaign:admin
contact_center:delete:outbound_campaign:admin
```

Write creates a campaign. Read covers both getting one campaign and listing campaigns. Update applies to a campaign and also to its status, and delete removes a campaign.